Friday afternoon seems like a fine time for a small upgrade, thinks the developer of a laundromat chain's machine-fault explainer. A newer release of Anthropic's Rust library is out, the first number is still zero, and only the middle number has moved. He plans to bump it and deploy without running anything.

That plan is risky. The Anthropic Rust SDK, the `anthropic` crate, follows SemVer (semantic versioning, the rules for what a version number promises) as Cargo defines it, described at https://doc.rust-lang.org/cargo/reference/semver.html. The SDK is also in beta, and minor releases before version 1.0 can include breaking changes. A change in the middle number may therefore require edits to his code.

He moves the upgrade to a branch, compiles, and runs his tests. They use the mock client that the `test-util` Cargo feature adds.